**How the prefix check treats a compaction summary**

The prefix check is the comparison that Claude models with preserved thinking, `claude-haiku-5-5` among them, make between an earlier thinking block and the conversation that produced it. Compaction replaces part of that conversation with a summary, which is a change to what came before the thinking. The check allows that substitution when the API wrote the summary. As a result, thinking in kept turns (the turns after the compaction block) can remain valid, provided the other conditions for kept thinking also hold. Compaction with preserved thinking is in beta with the `compact-2026-09-04` header.